Woodworkers use a cut-list calculator that calls Claude Fable 5.2 and never sets `thinking`. When a request is declined, the app retries on Claude Opus 4.8 with a credit token, which redeems fallback credit from the refusal. The developer notices that these retries come back with no thinking.

Claude Opus 4.8 runs without thinking when the request has no `thinking` field. Adding the field to the retry alone looks like the fix, but that change fails the credit token's match.

The setting has to be there from the start. Put it on the first request to Claude Fable 5.2 and leave it in place on the retry to `claude-opus-4-8`:

```json
{"thinking": {"type": "adaptive"}}
```

With the field identical in both requests, it doesn't break the match, and Claude Opus 4.8 keeps thinking on.